**Isolating one key's traffic inside one workspace (Python)**

Start by finding the two IDs, either in the Claude Console or by calling List API Keys and List Workspaces. Then hand them to the usage method of the beta Usage and Cost Analytics API, splitting by service tier to get a single whole-period row for each tier:

```python
client = anthropic.Anthropic()

workspace = "wrkspc_01JwQvzr7rXLA5AGx3HKfFUJ"
key = "apikey_01Rj2N8SVvo6BePZj99NhmiT"

for row in client.beta.organization.analytics.usage.list(
    starting_at="2026-09-14T00:00:00Z",
    ending_at="2026-09-21T00:00:00Z",
    workspace_ids=[workspace],
    api_key_ids=[key],
    group_by=["service_tier"],
):
    print(row.group.service_tier, row.usage.total_tokens)
```

The narrowing is done by `workspace_ids` and `api_key_ids`, each of which takes a list. The API key dimension applies only to Claude Console organizations.